**`re.search` on `<is_correct>` in the Claude Cookbook RAG guide**

`re.search` with the pattern `<is_correct>(.*?)</is_correct>` is how the Python code in the Claude Cookbook guide "Retrieval augmented generation" extracts the verdict from the judge's reply, stored in `response_text`. The captured text is stripped, lowercased and compared with `"true"`. No fixed XML root element is assumed, because the reply from the judge model, Claude Sonnet 5.5, may include the opening `<evaluation>` tag or a short preamble.

```python
match = re.search(r"<is_correct>(.*?)</is_correct>", response_text, re.DOTALL)
if match is None:
    raise ValueError("no <is_correct> tag in judge response")
is_correct = match.group(1).strip().lower() == "true"
```